**`virtiofsd` and the offline Linux package of Claude Desktop on 3P**

`virtiofsd` appears in the list of QEMU and UEFI firmware packages that tasks use in Claude Desktop on third-party (3P), but it is optional with the offline Linux package. That package ships its own copy. On a device with no `virtiofsd`, Claude's virtual machine uses the packaged copy. This holds even when the readiness check reported `virtiofsd` as missing before the install.